**Does deleting a memory through the Claude API on Amazon Bedrock just return an empty body? I wasn't planning to parse the response at all.**

There is a body. The beta Delete a Memory endpoint on Amazon Bedrock returns a `BetaManagedAgentsDeletedMemory` object, which serves as the confirmation of the delete. The example response for HTTP 200 has three fields, `id`, `memory_id` and `type`:

```json
{
  "id": "id",
  "memory_id": "memory_id",
  "type": "memory_deleted"
}
```

The strings shown for `id` and `memory_id` are placeholders, while `type` has the value `memory_deleted`. If you sent the optional `expected_content_sha256` query parameter and it didn't match the memory's current `content_sha256`, expect HTTP status 409 in place of this confirmation.